**Q: A teammate says I can turn on faster output for our Bedrock agent by adding `speed = "fast"` to the model block in Terraform. True?**

Not in that resource. In the Anthropic Terraform provider's `anthropic_beta_bedrock_agent` resource, a Managed Agents agent on Amazon Bedrock, `model.speed` is a read-only string, so the configuration does not set it.

The attribute is the inference speed mode, and its available values are "standard" and "fast". The default is `standard`. The `fast` mode provides significantly faster output token generation at premium pricing. Not all models support `fast`, and invalid combinations are rejected at create time. The attributes that a configuration can set in the `model` block are the required `id` and the optional `effort`.